`schedule` is a tool category, meaning a named group of pre-built tools, in the breakouts of Anthropic's Python Agent SDK workshop (`anthropics/agent-sdk-workshop`). It supplies three tools: `get_calendar`, `find_meeting_slot` and `draft_email`. The category reads its data from `calendar.json`. Chief-of-staff agents and executive assistants are its intended uses, and it is enabled in the breakout's `config.py`.

```python
TOOL_CATEGORIES = ["schedule"]
```